**Decision guide: where does this instrument field go in ASM?**

When raw instrument output is mapped to the Allotrope Simple Model (ASM), each field needs a document location. The Field Classification Guide, a reference file of the instrument-data-to-allotrope skill in Anthropic's bio-research plugin (repository anthropics/knowledge-work-plugins), gives a rule for each category of field. Five of those rules can be asked as questions.

**Does the value describe the physical instrument and stay the same between runs?** It belongs in `device-system-document`. The fields are `model-number` for the instrument name, `equipment-serial-number`, `product-manufacturer`, `firmware-version`, `device-identifier` for the device ID, and `brand-name`.

**Is it about software, file metadata or data provenance?** Use `data-system-document`, which covers acquisition, analysis and conversion software. Its fields include `software-name`, `software-version`, `file-name`, `file-identifier` for the file path, and `ASM-converter-name`, which the guide illustrates with "allotropy v0.1.55".

**Does it identify or describe what was measured, rather than how?** Put it in `sample-document`, under `sample-identifier`, `written-name` (the sample name), `sample-role-type`, `batch-identifier`, `description` or `location-identifier` (the well position).

**Is it a configurable instrument parameter that affects measurement?** The destination is `device-control-aggregate-document`. Fields there include `sample-volume-setting` for injection volume, `detector-wavelength-setting`, `compartment-temperature`, `flow-rate`, `exposure-duration-setting`, `detector-gain-setting` and `illumination-setting`.

**Is it a direct reading that wasn't computed from other values in this analysis?** The guide calls such readings "ground truth" data and sends them to `measurement-document`. Fields include `absorbance`, `fluorescence`, `total-cell-count`, `peak-area`, `retention-time`, `cycle-threshold-result` for a Ct value, and `mass-concentration` for a measured concentration.